AI Fluency: Framework and foundations is offered on Claude Academy under "Build your AI fluency" in the "Claude for personal use" collection. It teaches a learner to collaborate with AI effectively, efficiently, ethically, and safely. The method it uses is the 4D framework, named for its four parts: Delegation, Description, Discernment, and Diligence.